**Q: Am I right that when Claude works across Excel and PowerPoint, changing an input carries through to the slide?**

Yes, that matches Anthropic's description. In its "Cowork and plugins for finance" announcement, Anthropic says that when inputs change, Claude automatically updates the rest of the workflow. The example it gives is an equity analyst who asks Claude to do three things: analyze earnings, update a financial model and build a summary slide. The analyst gets all three done without switching tools, because Claude carries context between Excel and PowerPoint. The summary slide is part of that workflow, along with the earnings analysis and the model.